# How to build a git-hosted plugin marketplace for Claude Desktop on 3P

These steps create a repository that holds an organization's Claude plugins and the catalog that lists them.

1. **Prepare the devices.** Windows devices need Git for Windows, macOS devices need the Xcode Command Line Tools, and Linux devices need the `git` package. Devices on Claude Desktop 20.12914.0 or later can go without, unless a marketplace entry has `credentialKind` set to `"userGit"`. A marketplace that a user adds in **Code** requires Git on those versions too.

2. **Give each plugin a folder**, such as `plugins/expense-policy`. Commit its contents as regular files. Claude Desktop fetches neither git submodules nor files kept in Git Large File Storage (LFS).

3. **Commit dependencies.** When a plugin's hooks or MCP servers import npm packages, commit the plugin's `node_modules` folder as well. Claude Desktop doesn't run `npm install` for plugins from your marketplace.

4. **Write the catalog** at `.claude-plugin/marketplace.json` in the repository's root, using Claude Code's marketplace format:

```json
{
  "name": "acme-internal",
  "owner": { "name": "Acme IT" },
  "plugins": [
    {
      "name": "expense-policy",
      "source": "./plugins/expense-policy",
      "description": "Answers questions about Acme travel and expense policy"
    }
  ]
}
```

5. **Check the marketplace `name`.** It may be up to 128 characters long and may use ASCII letters, digits, periods, underscores and hyphens. The first character has to be a letter or digit, and the last can't be a period. Three names are reserved: `unknown`, `org` and `org-provisioned`.

Once the repository is ready, add the marketplace to the configuration that you manage for Claude Desktop.